**Q: I switched a feature off on the Capabilities page and saved, thinking that would disable it company-wide. One group still has it. What did I miss?**

That group's permission policy keeps the feature on. In the Enterprise Admin Console for Claude Desktop 3P, turning off a feature on the **Capabilities** or **Connectors** page doesn't remove it from such a group. To turn it off for those groups too, click **Turn off for everyone** under the switch, and then click **Save changes**. The switches under **Allowed surfaces**, such as the one for Code, don't have that button. For those, open the group's policy under **Organization settings > People > Permission policies** and change it there.